# Troubleshooting contract redlining in Claude Cowork

**The green, yellow and red ratings look generic.** The ratings should express deviation from your contract playbook, the team's own standard positions, and not from a textbook. Tell Claude to mark each clause against the playbook.

**Problems are identified, but there is nothing to send back.** Request both parts of the answer for yellow and red clauses: paste-ready redline wording and a rationale that stands up with counsel.

**Routine clauses bury the important ones.** Hold standard clauses to a single line so that the detail concentrates on the risky terms.

**The format doesn't read like our team's work.** Drop an example that you like into the working folder, where the contract and playbook are. Claude follows its structure and voice.

**It is unclear which part of the draft to check first.** Add "flag anything you're not confident about" to the prompt.

**The same corrections come up on every contract.** Skills from a plugin, such as /review in the Commercial Legal plugin, can be customized. Say "Make what we've done in this task so far into a skill, or edit the /review skill with my feedback."

**Two reviewers score similar paper differently.** Share the customized /review, which holds the playbook, red-flag list and fallback positions, so the whole team applies one standard.

**The deal team is reading an outdated memo.** A memo goes stale when a new counterparty draft arrives. Have Claude publish the clause table as an artifact, giving the team one link, and refresh it by re-running the skill or scheduling it. You can also ask for a short "what changed since last turn" note at the top.